Saving an agent, starting a session from it, and serving each turn of that session are the three moments when Claude Managed Agents checks that an agent's pinned geography is still allowed by the workspace. The per-turn check means the test is repeated throughout a session rather than only at creation. The value being tested at all three moments is the agent's `model.inference_geo`, available under the `managed-agents-2026-04-01` beta header.